**Previewing breakage before moving to Claude Sonnet 5.6**

*I'm wary of automated migrations rewriting my repo. Can Claude just tell me what would break first?*

Yes. The `/claude-api` command lets Claude help you build with Claude Sonnet 5.6, and you can ask for a report with no edits:

```text
/claude-api list what breaks moving to claude-sonnet-5-6. Don't edit code.
```

After reviewing the list, run the migration itself:

```text
/claude-api migrate this project to claude-sonnet-5-6
```

Prompts can be updated under your control as well:

```text
/claude-api update this project's prompts for claude-sonnet-5-6. Only fix behavior that I confirm.
```

To try the model away from your existing repo, the same command can start a fresh project:

```text
/claude-api build a small app that uses claude-sonnet-5-6
```